When an MCP URL contains a path, such as `/mcp`, clients look for its protected resource metadata (the RFC 9728 JSON that lists the authorization server) at a path-suffixed address first, following RFC 9728 section 3.1. A server built for lazy authentication, where a Claude connector delays OAuth until a protected tool is called, should cover that lookup and the unsuffixed one as well. In Express with TypeScript, the suffixed route for `/mcp` looks like this:

```ts
app.get("/.well-known/oauth-protected-resource/mcp", (_req, res) => {
  res.json(protectedResourceMetadata());
});
```

The general forms to serve are `/.well-known/oauth-protected-resource/<your-mcp-path>` plus `/.well-known/oauth-protected-resource`.